# Reference card: Java and npm failures in Agent Battle setup

In the Agent Battle workshop (anthropics/cwc-workshops), the `/cwc-setup` Claude Code command has Claude run `./setup.sh 2>&1` and read the result. A final boxed `OPEN THIS IN YOUR BROWSER` block means the stack is up. A `✗`, which comes from a `die()` line, means it failed, and Claude compares the error with the playbook in CLAUDE.md. The cases below concern Java and the bot's npm packages.

| Symptom | Cause | Remedy |
|---|---|---|
| `java not found` | Java is missing. | Install OpenJDK 21 as shown below, then re-run. |
| `Unsupported class file` in `/tmp/mc-server.log` | Java is too old. | Install version 17+. |
| `Address already in use` in `/tmp/mc-server.log` | A stale Java process holds port 25565. | Follow "Killing leftovers" in CLAUDE.md. |
| `npm install (bot) failed` | A corporate npm registry is the likely cause. | Reinstall from the public registry as shown below. |

On macOS, OpenJDK 21 comes from `brew` and is then symlinked:

```bash
brew install openjdk@21 && sudo ln -sfn $(brew --prefix openjdk@21)/libexec/openjdk.jdk /Library/Java/JavaVirtualMachines/
```

Linux uses one command:

```bash
sudo apt install openjdk-21-jdk
```

The npm repair deletes the bot's `node_modules` and `package-lock.json` and names the registry explicitly:

```bash
(cd bot && rm -rf node_modules package-lock.json && npm install --registry=https://registry.npmjs.org)
```

After each fix Claude runs `./setup.sh` again, which is safe to repeat because the script is idempotent. The loop ends at `▸ ready`, or at an error the playbook does not cover, in which case Claude describes what it sees and asks the participant whether to dig in.